**One validator cannot serve both joining and starting**

Sofia leads a small team building an internal company app with Zoom meetings inside it. A teammate wrote a single check for both entering an existing meeting and launching one, and she doubts that the two actions need the same inputs.

They do not. The Wrapper API Reference in the Zoom plugin, a partner-built Claude plugin in Anthropic's knowledge-work-plugins repository, shows two fields trading places in the Zoom Meeting SDK React Native wrapper. `zoomAccessToken` is required to start a meeting but optional to join one. `meetingNumber` is required to join a meeting but optional to start one. Both calls require `userName`.

```ts
await joinMeeting({ userName, meetingNumber });
await startMeeting({ userName, zoomAccessToken });
```

Sofia asks for two checks: the one before `joinMeeting` insists on `meetingNumber`, and the one before `startMeeting` insists on `zoomAccessToken`.